`ContentBlockParam` works alongside `ToolResultBlockParam` and `CodeExecutionTool20260120` when programmatic tool calling is written with the Claude API C# SDK. The feature runs on `client.Messages.*`, the non-beta endpoint, whose types come from `Anthropic.Models.Messages`. The date suffix on the code execution class deserves attention: programmatic tool calling is listed with `CodeExecutionTool20260120`, whereas Agent Skills is listed with a different class, `CodeExecutionTool20260521`.

```csharp
using Anthropic.Models.Messages; // non-beta types for client.Messages.*
```